Each time a model is announced, Wei, a protein biochemist, reads the published scores, tries a few random prompts, and ends up with no firm opinion about whether to change how he works.

AI Fluency for Scientists (beta) on Claude Academy addresses this in the section "Set benchmarks for the progress that matters to you." New models come out often, and their public scores say little about one scientist's own work. Learners therefore build their own benchmark, a fixed set of tasks with answers decided in advance, to measure the tasks they care about.

Because the test is repeatable, Wei can tell in minutes whether a new model is better at his work. The course also has him decide in advance what he will do when a model does improve.